IT and admins are the department, and API is the account type, under which Anthropic's changelog filed an announcement about managing Claude Code deployments on a cloud provider. That entry reported the availability of a self-hosted control plane with SSO login, central policy, role-based access, and per-user cost tracking. The product it announced is the Claude apps gateway.